In preserved thinking on the Claude API, `model_binding_mismatch` comes from the model check, which asks whether the model now receiving a replayed thinking block reads blocks from the model that produced it. It arises when routing sends the conversation to a model that cannot read its earlier thinking. Typical triggers are a downgrade, a route to a cheaper model and a fallback. There is no `pattern` attached to it and no header.